At a bakery franchise, every app that uses the company login has to be entered by hand by an administrator; apps can't enroll themselves. A developer connecting Claude to a flour-ordering tool asks what to hand the administrator.

The tool is an MCP server added as a connector in Claude Enterprise through an MCP tunnel. You need your own OAuth client when the authorization server supports neither of these:

- dynamic client registration
- Claude's OAuth client, which uses a Client ID Metadata Document

The franchise's server supports neither, so the administrator registers a client with the authorization server and gives it this callback URL:

```
https://claude.ai/api/mcp/auth_callback
```

The developer then records the client ID that the server issued.